One project can need several kinds of official Claude API tooling. Its shell scripts can use the `ant` command-line tool. Its application code can call the Messages API through a general-purpose client SDK. Its workspaces and agents can be managed as code with the `anthropics/anthropic` Terraform provider. A component written against another framework's API can reach Claude through one of Anthropic's libraries and integrations. Those four categories are the complete set of official tooling kinds that Anthropic provides for building with the Claude API.